**Telling whether an MCP push subscription was accepted**

The first thing a client receives after sending `events/stream`, the long-lived push request of the Model Context Protocol Events extension (SEP-3415, created 2026-10-05), shows whether the subscription succeeded. A JSON-RPC error returned right away means that it was invalid, with `NotFound`, `Forbidden`, `InvalidParams` or `Unsupported`, and that no stream exists. A valid subscription is confirmed with a message holding a `cursor`, a `truncated` flag and the heartbeat interval that the server granted in `heartbeatMs`. That message is `notifications/events/active`, and event delivery by notification starts after it.